**The `azure_ad_token_provider` argument of `AnthropicFoundry`**

`azure_ad_token_provider` is the constructor argument that makes `AnthropicFoundry`, the Foundry client in the Anthropic Python SDK, authenticate with Azure AD (Microsoft Entra) instead of an API key. It accepts a token provider, such as one built with the helpers in `azure.identity`, and is passed alongside `resource`, the name of the Foundry resource. This option is offered for enhanced security.

```python
from anthropic import AnthropicFoundry
from azure.identity import DefaultAzureCredential, get_bearer_token_provider

token_provider = get_bearer_token_provider(
    DefaultAzureCredential(), "https://ai.azure.com/.default"
)

client = AnthropicFoundry(
    azure_ad_token_provider=token_provider,
    resource="my-resource",
)
```